Ayesha runs operations for a literacy charity. She maintains the custom fields and rules that keep gifts moving automatically, and the treasurer has just asked her for figures to put in a quarterly report.

With the Chariot plugin for Claude, both tasks can be done from a conversation. The plugin lets users manage the custom properties and policies that automate their donation pipeline, which is Ayesha's upkeep work. For the treasurer's request, it lets users read deposits, ledger transactions and invoices, and export their data for reporting. The verbs differ by area: properties and policies are managed, while deposits, ledger transactions and invoices are read. Ayesha would connect the charity's Chariot account, review the financial records, and then export the data the report needs.